A few sentences of store policy, already held in memory, can be made citable inside a Claude Messages API request. The words to be cited belong in `data`. A label can go in `title`, and background can go in `context`, which is never used as cited content.

```json
{
  "type": "document",
  "source": {
    "type": "text",
    "media_type": "text/plain",
    "data": "Returns are accepted within 30 days. Shipping is free."
  },
  "title": "Store Policy",
  "context": "Posted at the checkout page",
  "citations": { "enabled": true }
}
```

This shape is the inline plain text `document` block, identified by its `text` source.